Reading code is required of the agent in the Claude Managed Agents cookbook `CMA_orchestrate_issue_to_pr.py`, because the issue it is given is vague enough to make that necessary. The problem described is a Unicode one: the input `Café Culture` comes out as `caf-culture`. Within the cookbook's example data in anthropics/claude-cookbooks, a mock of a maintainer workflow that runs from issue to merged pull request, this bug report is the file `issue_42.json`.